The Plugin Installation Settings endpoints are a beta part of the Claude API, grouped under the path `/v1/organizations/plugins/{plugin_id}/installation_settings`. They work on Plugins that an organization owns. An installation setting says which members such a Plugin is for, and the group offers three operations on these settings: listing them, setting one, and removing one. Each operation identifies the Plugin through the `{plugin_id}` segment of the path.

```
/v1/organizations/plugins/{plugin_id}/installation_settings
```